Kenji, a translator in Osaka, has three email addresses: one for clients, one on his Claude Max account, and one for the Apple account on his iPhone. He typed the client address into the signup form for Claude Duet, and he still can't get into the app.

The mismatch is a likely cause. Access to Claude Duet, the research preview of Claude that you message like a person, is tied to the email address given on the waitlist. You might not have access if that address doesn't match your Claude account, or the Google or Apple account on your phone.

To avoid this, existing Claude users should enter the email address on their Claude account when joining the waitlist. During phone setup, use the Apple or Google account linked to that same address. Invitations also go out in waves, so waiting alone doesn't prove a mismatch.